**Briefing: what to review before adding Synapse.org to Claude**

*What it is.* The Claude marketplace carries a plugin called Synapse.org (claude.com/marketplace/plugins/synapse-org). It supplies search and metadata tools for scientific data held in Synapse, and the page offers an "Add to Claude" option.

*What it is for.* Researchers use it to find and explore datasets produced by collaborative research projects. Searches cover genomics data, imaging data and clinical data, on topics that include cancer, neurodegenerative diseases and rare diseases, among others.

*How your data is processed.* The listing asks anyone using an MCP server with Claude to review Anthropic's data handling policies in order to understand how their data is processed. Anthropic publishes these policies separately for two account types:

- Consumer accounts: https://privacy.claude.com/en/collections/10672565-data-handling-retention
- Commercial accounts: https://privacy.claude.com/en/collections/10672411-data-handling-retention

*Who is responsible for compliance.* Responsibility stays with the user. In the listing's words, "You remain responsible for compliance with any data use restrictions and Synapse Terms of Service." Those terms are published at https://www.synapse.org/TrustCenter:TermsOfService.

*Two separate matters.* The notices come with documents from different places. Anthropic's policies, on privacy.claude.com, explain how a user's data is processed when an MCP server is used with Claude. The Synapse Terms of Service, on synapse.org, together with any data use restrictions, are what the user must comply with.